**To keep history small, my manual Claude tool loop saves only the text of each assistant reply. Any harm in that?**

There is harm: you lose the `tool_use` blocks, which record the calls that your results answer. On every turn that continues a manual agentic loop on the Claude Messages API (`stop_reason` of `tool_use`, `pause_turn`, or `compaction` when `pause_after_compaction` is set), append the whole `response.content`. In Python:

```python
messages.append({"role": "assistant", "content": response.content})
```

The other half of the bookkeeping is on the results side. Each `tool_result` you send must include the `tool_use_id` of the call it answers. If one response asks for both a weather lookup and a database search, each of the two results carries the ID of its own call.